By default, an AWS account is not ready to issue the STS identity tokens that Claude API Workload Identity Federation (WIF) exchanges, because a required setting starts out disabled. The setting applies to the whole account. It can be changed under IAM > Account settings in the AWS console, or programmatically with Python and `boto3`:

```python
import boto3

boto3.client('iam').enable_outbound_web_identity_federation()
```

The console labels this flag Outbound web identity federation.